`.build()` sits in the middle of an `AgentCreateParams` chain for Claude Managed Agents (beta) in the Rust SDK, not at its end. Ahead of it, the builder from `AgentCreateParams::builder()` receives `.name(...)` and `.model(...)`. After it, the returned value takes the system prompt through `.system(...)` and the agent toolset through `.add_tool(...)`.

```rust
let params = AgentCreateParams::builder()
    .name("Coding Assistant")     // builder
    .model("claude-opus-5-6")     // builder
    .build()
    .system("You are a helpful coding assistant.") // built value
    .add_tool(toolset);                            // built value
```